**SSH session continuity and automatic recovery (Claude Desktop v2.42304.0, 3P)**

SSH sessions in third-party (3P) deployments of Claude Desktop received two additions in v2.42304.0 on 2026-10-15. The macOS and Linux apps gained support for an SSH session carrying on across an app restart. Automatic recovery arrived on every platform: if Claude Code on the remote host was lost partway through a task while the app was running, the app restarted Claude Code and continued the task, even when nobody was at the computer.